# Questions and answers: /ship, branches, and base branches

These answers cover `/ship`, the Claude Code command that can commit your changes, push the branch, and open a pull request under your name before Claude reviews it.

**I'm on the default branch. Do I need to branch first?**
Normally not. `/ship` makes a new branch and switches your checkout to it. Public repositories are the exception described below.

**My own pull request is already open for this branch. What happens?**
`/ship` can commit and push onto it, although in some cases it doesn't commit your changes. On bitbucket.org, switch off auto-merge beforehand, because the push could merge before the review takes place.

**How do I target `develop` or some other base branch?**
On GitHub, open that pull request yourself, then type `/ship`. On GitLab, Bitbucket, and Azure DevOps, name the base on every run:

```
/ship origin/develop
```

**What if the pull request comes from a fork?**
GitHub needs a remote for the parent repository. Without permission to push there, the watch (Claude's continuing work on the pull request) runs only until someone else leaves a comment or a review. GitLab, Bitbucket, and Azure DevOps need the base named, and Claude can't see the checks or comments on that pull request:

```
/ship upstream/main
```

**Does a public repository change anything?**
Yes. `/ship` won't commit your changes, so commit them yourself on a branch other than the default branch. In a terminal, `/ship` then pushes those commits and, when no pull request is open yet, opens one.